Dynamic filtering activates automatically in the Claude API's web search and web fetch versions dated `_20260209` or later, on Claude 4.6 and later models (Fable and Mythos included). The feature, which has Claude write and execute code to filter search results before they reach the context window, is built into those tool versions. It requires no beta header, and the `code_execution` tool does not have to be declared separately.